The egress gateway image and the `cma-filesync` image are two builds that certain Kubernetes deployments of self-hosted Claude Managed Agents repeat at every upgrade. If you use the egress gateway, build and push its image with the tag that the new release's other images carry. If you copy files in and out of sandboxes through the Files API, build and push `cma-filesync` from the new archive. Sandbox pods can't start when that image is missing.